**Turning script output into events for Claude (Python Agent SDK)**

A shell script that prints one line per occurrence can serve as a live event feed for Claude. In the Python Agent SDK, that script goes into the `command` field of the `Monitor` tool, which runs background sources and delivers their events. One stdout line equals one event, and the script's exit is what brings the watch to a close. The permission rules that govern the `Bash` tool apply to this script too.

```python
"command": str | None,  # each stdout line is an event, exit ends the watch
```